An engineering manager, Adaeze, must estimate how much work a full wrapper library for Zoom's phone features would take. A rough measure of the API's size would let her plan.

The Phone reference in the Zoom plugin, a partner-built Claude plugin in anthropics/knowledge-work-plugins, gives three counts for the Zoom Phone API: 354 endpoint operations, 213 path templates and 47 tags. Operations outnumber path templates because one path can serve several HTTP methods. For example, `/phone/alert_settings/{alertSettingId}` is a single template with three operations: GET, PATCH and DELETE. Tags are the groups under which operations are listed, such as Alerts or Call Queues.

Covering everything in the reference would mean 354 operations, and Adaeze can use the 47 tags to divide them among her team.